Intuit QuickBooks in Claude has two fixes for connection trouble. If sign-in or connection fails, the user should check that they are signing in with the Intuit account that has access to their QuickBooks company, then disconnect QuickBooks in Claude and connect it again. If Claude keeps asking to reconnect, the user should disconnect QuickBooks, wait a moment, and then reconnect once.